Why would an agent's first call to a tool go through while a later call to the same tool does not? In the Claude Managed Agents beta, this can happen when the server judges each call individually before execution. Its assessment draws on context that includes the call's input, the agent's previous calls, the tool itself, and what you requested (your intent). The permission policy that produces this per-call evaluation is `auto`.